**Clearing both thinking and tool results: which goes first**

An agent on the Claude API that uses extended thinking and tools may want both kinds of old content removed automatically. Doing so takes two context editing strategies in one list, and their order is fixed: the thinking strategy goes ahead of the tool-result strategy. In identifiers, `clear_thinking_20251015` must precede `clear_tool_uses_20250919` within `edits`. Context management was in beta in the Claude Cookbook tutorial of May 22, 2025 for Claude Sonnet 4.6.

```python
CONTEXT_MANAGEMENT = {"edits": [
    {"type": "clear_thinking_20251015",   # must be first
     "keep": {"type": "thinking_turns", "value": 1}},
    {"type": "clear_tool_uses_20250919",
     "trigger": {"type": "input_tokens", "value": 5000},  # demo value
     "keep": {"type": "tool_uses", "value": 2}},
]}
```